Whether a Canva design actually contains the intended images can be confirmed only by exporting it and looking at what rendered. An empty, stale or wrong-typed `asset_id` does not make an autofill job fail: Canva produces a design with default placeholder graphics and returns `status: success` anyway, since that status confirms acceptance of the request and creation of a design, nothing more. The warning comes from the gotchas file of the canva-creator skill, part of Anthropic's small-business plugin.